A follow-up such as "Tell me more about the second one." depends on the agent recalling an earlier answer. The local Docker research agent in Anthropic's claude-cookbooks repository provides that recall in hybrid mode, its server path, when the follow-up is posted to the session ID used for the first message, here `demo-1`:

```bash
curl -N -X POST http://localhost:8000/sessions/demo-1/messages \
  -H 'Content-Type: application/json' \
  -d '{"prompt":"Tell me more about the second one."}'
```

First messages and follow-ups both go to `/sessions/<session_id>/messages`.